A lawyer helping a construction firm prepare a bid for a Chilean public tender faces a long stack of documents. She needs to know what guarantee is required and wants the answer tied to the exact text.

KIM is Masnet's document assistant, and it answers with citations. In the Masnet plugin for Claude, the `masnet-bases-y-kim` skill reads what a tender requires across three places: the bases (the tender's governing documents), the annexes and the forum. It also puts questions to KIM. The skill is meant for when a person asks what the bases say or require, so her question about the guarantee fits it directly, and the citations in KIM's answer let her check the passage in the documents.